An MP3 can be produced from the PCM audio that a Zoom Video SDK for Linux application captures through its raw audio callbacks. With the captured data saved as `output.pcm`, one command does the conversion, passing the format `s16le` and the rate `32000`. The Linux guide in the Zoom plugin's video-sdk skill (anthropics/knowledge-work-plugins) gives it as an `ffmpeg` invocation:

```bash
ffmpeg -f s16le -ar 32000 -i output.pcm output.mp3
```